Does any platform offer Claude's running token countdown for agentic loops as a non-beta feature, or on all models? None does. On the Claude API, Claude Platform on AWS, Claude Models on Google Cloud and Microsoft Foundry alike, the capability is marked beta and restricted to select models, with between six and 15 models supported depending on the platform. Its name is task budgets, and it is set through `output_config.task_budget` in the Messages API.